`File`, a field of `anthropic.FileUploadParams` in the Claude API Go SDK, accepts an `io.Reader` holding the content to upload to the Files API. A file opened with `os.Open` qualifies. The reader is typically wrapped in `anthropic.File()`, which adds a filename and content type, before the parameters go to `client.Files.Upload`.

```go
f, _ := os.Open("./upload_me.txt")
defer f.Close()

meta, err := client.Files.Upload(ctx, anthropic.FileUploadParams{
    File: anthropic.File(f, "upload_me.txt", "text/plain"),
})
```

No beta header is involved; SDK 1.65.0 or later is required.